A Claude API federation issuer needs signing keys, and it can find them through OIDC discovery or have them set inline. Discovery is the better route. Inline keys go in the issuer's `jwks` attribute and stay the same until you edit the configuration, so steer clear of them. A similar restraint applies to the Workload Identity Federation rule. Unless the tokens your workloads mint carry a custom audience, don't set the rule's `audience` field.